**My plugin's post-edit hook fires fine in Claude Code, but how does the script know which file Claude just touched? I only want to run Prettier on that one.**

The path is in the hook's input, at `.tool_input.file_path`. For a Claude Code plugin hook on `PostToolUse` with the matcher `Write|Edit`, which runs after Claude writes or edits a file, the script can extract that value with `jq` and pass it to Prettier:

```bash
#!/bin/bash
f=$(jq -r '.tool_input.file_path') && npx prettier --write --ignore-unknown "$f"
```

The first half stores the edited file's path in `f`, and the second half formats just that file. Save it in the plugin, for example as `scripts/format.sh`, and point the hook's `command` at `${CLAUDE_PLUGIN_ROOT}/scripts/format.sh`.